**Knowing when a batch listing is finished**

A loop that pages through Message Batches on the Claude API needs a signal for whether another page is left to fetch. The List Message Batches response (`GET /v1/messages/batches`, part of the beta API reference) supplies it as a true or false value called `has_more`. Its answer applies to the direction in which the request was paging: `true` means further results lie that way, and `false` means none do.